**I put `cache_control` on the advisor tool entry. That turns on caching for the advisor's calls, right?**

You've set a valid property, but not the one that does that job. The advisor tool (beta, Messages API) accepts the generic properties any tool definition can carry: `cache_control`, `allowed_callers`, `defer_loading` and `strict`. So `cache_control` is allowed on the entry, with its generic meaning.

Caching of the advisor model's own transcript across calls within a conversation has a dedicated parameter named `caching`, which is `null` (off) by default. Switch it on like this:

```json
{
  "type": "advisor_20260301",
  "name": "advisor",
  "model": "claude-opus-5-6",
  "caching": {"type": "ephemeral", "ttl": "1h"}
}
```

Treat `cache_control` and `caching` as two separate settings in your configuration.